**I've advised clients for years and want to check how exposed a saved model is to capital gains distributions. What does the BlackRock Advisor Center plugin for Claude offer there?**

The relevant skill is `tax-and-capital-gains-analysis`. Part of the BlackRock Advisor Center plugin in the Claude marketplace, it analyses capital gains distribution exposure with Advisor Center analytics. It works on a saved portfolio, household or model, so your saved model qualifies. The result is one section rendered inline in the chat, and it includes estimate status and distribution cut-offs. For comparison, the same plugin's `portfolio-review` skill presents its review in four inline sections.